A desktop task ends when `claude-opus-5-6` analyzes the latest tool results, determines that no more actions are needed, and replies to the user in text. Until then, each Messages API response in the computer use agent loop (the request-and-result cycle of `computer_toolset_20260801`) brings more calls to perform and answer with `tool_result` blocks. A text block can sit beside those calls too, so the signal for pending work is the response's `stop_reason` field with the value `tool_use`.